**The Inference hooks transcript: contents and exclusions**

The transcript in an Inference hooks prompt frame is the conversation up to the current model call. It contains message text, tool calls and their results, extracted attachment text, and prior turns. It never includes system prompts, tool definitions, Claude's hidden reasoning, or raw file bytes. Only a file frame, sent when **Check files** is on, can hold a file's bytes. A turn whose every block is excluded is omitted entirely, so the AI security server can't assume strict `user` and `assistant` alternation. Inference hooks are available only to Claude Enterprise organizations.